**Questions and answers on audio and communication in the Zoom Video SDK Windows samples**

The answers follow the samples guide in the Zoom plugin's Video SDK Windows skill, which describes Zoom's official sample applications.

*Is audio connected at the moment of joining?*
Not in the VSDK_SkeletonDemo pattern. The session context carries the session name and the JWT, and turns the audio connection off:

```cpp
ZoomVideoSDKSessionContext ctx;
ctx.sessionName = L"session";
ctx.token = L"jwt";
ctx.audioOption.connect = false;
sdk->joinSession(ctx);
```

*Which sample reads a session's audio?*
VSDK_getRawAudio. It captures raw PCM (pulse-code modulation) samples, either mixed across all participants or separated per user. The mixed callback looks like this:

```cpp
void onMixedAudioRawDataReceived(AudioRawData* data) override {
    char* buffer = data->GetBuffer();
    int length = data->GetBufferLen();
    int sampleRate = data->GetSampleRate();  // 32000 Hz
    int channels = data->GetChannelNum();     // 1 or 2
    // Process PCM audio...
}
```

*How does an app send its own audio?*
VSDK_sendRawAudio acts as a virtual microphone. It implements `IZoomVideoSDKVirtualAudioMic` and demonstrates sending PCM audio and matching the sample rate.

*Can telephones take part?*
Two samples deal with the PSTN, the public switched telephone network. VSDK_CallIn supports phone dial-in, and VSDK_Callout supports phone dial-out.

*What about messages that are not audio?*
VSDK_CommandChannel, the third sample in the guide's communication group, sends and receives custom commands. The guide lists it at 60 messages per second.